**Q: My Claude plugin is sitting in review for our organization's library. Is it frozen until someone approves it, and how will I know when that happens?**

It isn't frozen. While a plugin you submitted with "Publish to org" on a Team or Enterprise plan waits for review, you can go on using and editing your own copy. You can also withdraw the submission if you change your mind.

The plugin displays one of three statuses: pending, changes requested, or published. A status of changes requested comes with the reviewer's note. When the plugin is approved, you receive an email, so there's no need to keep checking.